Contributors to the Anthropic SDK for Rust keep all right, title and interest in the work they submit, with one exception: the license granted to Anthropic, PBC and to those who receive software it distributes. Their rights to use their own Contributions for any other purpose stay as they were. Both points are written into the project's Individual Contributor License Agreement (CLA), version 2.2.